Marisa runs a small bakery and spends her evenings planning her father's seventieth birthday party. She has heard people mention Claude and assumes it must be office software, useful for spreadsheets and little else, so she has never considered it for the party.

Claude is an AI assistant made by Anthropic. A person uses it by chatting with it, and it can act as a collaborator on the things that person cares about, whether those things belong to work or to home. The bakery and the birthday party both qualify. Marisa can open Claude, describe in her own words what she is trying to get done, and work on it in conversation. She might bring a bakery project one day and the party plans the next.